A junior C developer, Kofi, believes that writing a zero into the last slot of an array after a copy keeps the copy safe. His mentor points him to "The vulnerability detection agent", a Claude Cookbook recipe dated April 22, 2026 that runs `claude-opus-4-7` through the Python Claude Agent SDK. Its demo target `canary.c` contains this pattern. In the sample output, the agent's threat T2 is a stack buffer overflow: `parse_bravo` copies up to `n-1` bytes of a `B`-prefixed file into a 16-byte stack array (`canary.c:15-16`) and then runs:

```c
name[15]=0
```

The agent noted that this line only truncates the printed string and does not prevent the overflow. The refined threat model rated T2 critical, with exploitability depending on the stack protector, PIE and ASLR in the shipped build.